**Who approves the word-for-word memory copy**

No user sees a consent prompt before Claude copies memory notes verbatim from a cloud provider setup of Claude Desktop into Claude Enterprise. Two things decide whether the copy runs. Anthropic must have enabled memory migration for that particular organization, which an admin can confirm with the Anthropic account team. The computer must also have a certain key deployed, and that deployment counts as the organization's sole approval. The key is `importThirdPartyHistoryIntoOrgUUID`.